**Kotlin LSP (Claude Code plugin)**

Kotlin LSP is a plugin listed in the Claude plugin marketplace at claude.com/marketplace/plugins/kotlin-lsp. Its listing describes it as a "Kotlin language server for Claude Code, providing code intelligence, refactoring, and analysis." Those three areas define its scope: it gives Claude Code language-aware understanding of Kotlin code, the ability to refactor that code, and analysis of it. The plugin is built on JetBrains' official Kotlin Language Server.